"Loop engineering: Getting started with loops" is a Claude Code article by Delba de Oliveira and Michael Segner, dated June 30, 2026. It defines loops as agents repeating cycles of work until a stop condition is met. One piece of its advice on managing a loop's token usage is to choose the right primitive and model for the job. The authors note that smaller tasks don't need multiple agents or loops, and that some tasks can use cheaper and faster models.